**Code links in my Code Review Plugin comments render wrong on GitHub. A short commit hash should be fine in those URLs, right?**

No, an abbreviated hash is one of the things that breaks them. Links in reviews from Anthropic's Code Review Plugin must follow this exact format to render correctly in GitHub:

```
https://github.com/owner/repo/blob/[full-sha]/path/file.ext#L[start]-L[end]
```

Three rules apply. The commit SHA must be the full one, not a shortened form. The lines must be given in `#L` notation. And the link must carry a line range that includes at least 1 line of context. A range ending such as `src/auth.ts#L67-L72` shows the notation in use.